A print shop's quoting assistant has a settings form where staff choose which revision of each instruction bundle Claude loads. The developer wants to know which values the form should allow.

The bundles are Agent Skills, referenced in the `container` parameter of a Messages request. A reference's `version` accepts a version ID (`skver_...`) or `latest`. Anthropic Skills, the pre-built ones with `type` set to `anthropic`, also accept the catalog version. This Python request pins a custom Skill and lets `xlsx` track the newest:

```python
response = client.messages.create(
    model="claude-opus-5-6",
    max_tokens=4096,
    container={
        "skills": [
            {
                "type": "custom",
                "skill_id": "skill_01AbCdEfGhIjKlMnOpQrStUv",
                "version": "skver_01AbCdEfGhIjKlMnOpQrStUv",
            },
            {"type": "anthropic", "skill_id": "xlsx", "version": "latest"},
        ]
    },
    messages=[{"role": "user", "content": "Build a quote spreadsheet"}],
    tools=[{"type": "code_execution_20250825", "name": "code_execution"}],
)
```

With `latest`, a new upload by anyone in the workspace immediately changes what production runs.